SEP-1686, the Tasks proposal for the Model Context Protocol (MCP) created on 2025-10-20, addressed agent-to-agent communication in multi-agent systems. In an internal Amazon system for answering customer questions, agents talking through MCP had to wait for slower peers, which produced cascading delays and prevented parallel processing. The proposal supported this case by enabling host applications to implement background polling for select tool calls, so that agents would not be blocked.